**Decision guide: which part of "Model Context Protocol: Advanced Topics" matches your question?**

Claude Academy's course "Model Context Protocol: Advanced Topics" deals with the Model Context Protocol (MCP), an open standard. Use your question to pick a place in the course outline.

**You want to learn about roots.** Look under "Core MCP features". The lesson "Roots" comes first and "Roots walkthrough" follows it directly. That walkthrough is lesson 6 of 11, and its listed length is 15 minutes.

**Sampling or notifications are what you need.** These also belong to "Core MCP features". That section has three topics in all (sampling, log and progress notifications, and roots), and each one gets a separate walkthrough lesson right after it. For sampling, the follow-up is "Sampling walkthrough". For log and progress notifications, it is "Notifications walkthrough".

**Your question concerns message formats or transports.** Go to "Transports and communication". "JSON message types" opens the section and "The STDIO transport" comes next. Three lessons then address StreamableHTTP: "The StreamableHTTP transport", "StreamableHTTP in depth", and "State and the StreamableHTTP transport".

**You want to test what you have learned.** The final section, "Assessment and next steps", includes a quiz named "Assessment on MCP concepts". A completion badge is listed in the same section.